**Requesting removal of content in connection with Claude's web search**

Anyone who wants content removed in connection with web search, the internet lookup feature of the Claude apps, follows a different route from someone with an ordinary support question. Support questions are handled through Online Safety Contacts. A removal request starts at https://support.claude.com/en/articles/10684638, the Claude Help Center page named "Report, block, and remove content from Claude".